Claude Tag, through which a team hands Claude work in its channels and threads, should be trusted a step at a time. Begin by giving both Claude and yourself ways to check the work. Only once its results on one kind of task are reliably good should you let it do more on its own.